**Requests fail when the pinned proxy is down**

Failed requests, rather than a quiet move to direct connections, are the expected result when Claude Desktop on 3P cannot reach a proxy that an administrator pinned by address. With `http://proxy.example.com:8080` pinned and that host unreachable, the app will not bypass it. This is how Claude Desktop 1.44121.1 and later treat the proxy named in the managed key `egressProxyUrl`.